**Sending a PHP request to Claude Opus 4.6 through Bedrock's US endpoint**

For US regional routing of Claude Opus 4.6 on Amazon Bedrock (`bedrock-runtime`), PHP code sets `model` to `'us.anthropic.claude-opus-4-6-v1'` and sends the request to a region that `us.` covers, such as `us-west-2`. Global routing uses `'global.anthropic.claude-opus-4-6-v1'`. Either way, the client is created by `Bedrock\Client::fromEnvironment()`:

```php
<?php

use Anthropic\Bedrock;

$client = Bedrock\Client::fromEnvironment();

$message = $client->messages->create(
    maxTokens: 256,
    messages: [
        ['role' => 'user', 'content' => 'Suggest a title for a cooking blog.']
    ],
    model: 'us.anthropic.claude-opus-4-6-v1',
);
```

An SDK release that defaults to API version `2026-10-21` can get a 400 error from Bedrock models numbered 4.6 or lower, so keep an earlier release pinned.